An agent in Claude Managed Agents can carry a system prompt, a text summary of what it is, and free-form key-value data. None of the three is required. The prompt goes in the string field `system`, the summary goes in the string field `description`, and the key-value pairs, whose keys the developer chooses, go in the object field `metadata`.

```json
{
  "name": "Test triager",
  "model": "claude-opus-5-6",
  "system": "You group failing tests by cause.",
  "description": "Triages nightly test failures",
  "metadata": {"owner": "qa"}
}
```